**Deciding which connectors Claude can use**

The choice of which connectors are available to Claude during a Claude Cowork task belongs to you, and there are two ways to make it. While you are at the chat box, open the "+" menu there. You can instead go to claude.ai/customize/connectors, the address of the page named Customize > Connectors.